A task budget is the signal for limiting tokens on the Claude API: it counts across the whole agent loop, the model can see it, and nothing enforces it. The matching stop is `max_tokens`, which the API enforces on one response and the model can't see. The pair differs in scope as well as in kind, since the budget spans every request in the loop while `max_tokens` covers a single response.